A chief operating officer at an asset manager has been asked where an AI model could help the people who place trades, and she wants a short list to bring to the desk heads. Anthropic's guide "The AI Investment Firm" offers one. For front-office trading and execution, it describes four main use cases for Claude:

1. Running trader analyses in a sandbox.
2. Investigating execution problems.
3. Answering cross-asset questions through market-data connectors.
4. Parsing dealer runs, broker email and chat into structured quotes.

Each item matches a different job on the desk. The first gives traders skills for their standard analyses. The second puts an agent with read-only access to work when fills, latencies or P&L look wrong. The third lets traders ask questions in plain language, and the fourth uses smaller Claude models to turn dealer chatter into structured data.